Which agents may the plan of a Managed Agents workflow run use? Saved agents, each resolved to a specific `version`, are listed in `predefined_agents`, and the plan's ability to define unsaved inline agents is set by `inline_agents`. Both sit inside the `workflows` member of a `multiagent_20261001` configuration when that member has `type: "enabled"`. If `workflows` has `type: "disabled"`, the agent cannot start workflow runs. The configuration is the `multiagent` field of the agent returned by the Claude API's beta Create Agent endpoint (`POST /v1/agents`), which requires the `managed-agents-2026-04-01` beta header.